**Moving the session viewer to a second browser**

Copying the viewer link for a Claude Managed Agents session into another browser after it is already open in one tab will not work, and neither will opening the link for the first time 5 minutes after it appeared. The link is single-use with a 2-minute window that starts when it is printed, although the original tab survives reloads. It comes from `ant beta:sessions connect --web` (`ant` CLI 1.32.0 or later), and rerunning that command is how to open the viewer in another place.